Optilogic's Claude Marketplace listing describes two capabilities for working with supply chain model results. First, it says Optilogic can compare multiple scenarios and run sensitivity analysis at scale, with the output and critical insights generated automatically. Second, it says the platform can translate the outputs of optimization models into decision-ready formats for planners, finance and executives.